Sending `mcp-client-2026-11-21` is required for images from Model Context Protocol (MCP) tools, yet three situations block them even with that header. One is a tool that reports an error. Another is the model: Claude 4.7 and earlier models, such as `claude-opus-4-7`, and Claude Mythos Preview never receive them. The third is a Microsoft Foundry deployment hosted on Azure. Together with a missing header, these are the cases in which the beta MCP connector in the Messages API leaves images out every time.